# Review comments on a draft Claude plugin onboarding guide

A teammate drafted onboarding notes on Claude plugins, the packages of skills, connectors, and sub-agents. Four lines need changes.

> "Find plugins in Settings."

Plugins live in Customize, in the left sidebar or at claude.ai/customize on the web, alongside skills and connectors. The sequence is the Plugins tab, the Discover tab, the plugin, then "Add." Tell Cowork users to open the "Cowork" tab first if their message box shows "Chat" and "Cowork" options. In the new Claude experience they open Customize directly. Mention that a self-built plugin file can be uploaded.

> "Your plugins appear in Claude Code however you log in."

Sync requires Claude Code v2.1.273 or later and a Claude account sign-in. It does not happen with an API key or on a cloud provider such as Amazon Bedrock. It covers installed and organization-distributed plugins and occurs once per Claude Code start. People who signed in on an older version wait up to a few hours, or run `/login` again to begin immediately.

> "Be careful, because the sync can alter your Claude account."

Delete this warning. The sync is one-way and only reads from the account. Anyone who wants it off sets `syncClaudeAiPlugins` to `false` in Claude Code settings.

> "Point the Cowork custom connector at our intranet server."

Bundled connectors set up services like Slack, Gmail, Google Drive, and DocuSign without individual connection steps. In Cowork, though, connector traffic goes through Anthropic's cloud instead of the local network. The custom connector's server must be reachable over the public internet from Anthropic's IP ranges.